Before approving a process change, Elena's director always asks the same things: what will be different, how do we start, how is it governed, and how will we know it helped? Elena, a program manager at an education software firm, usually builds that brief from scratch.

The plays in Claude Academy's AI-native SDLC (software development lifecycle) playbook follow a shape that answers those questions. Plays are the playbook's core units, and each one covers five things:

- What changes
- Getting started
- Concrete steps for implementation
- Governance considerations
- How you measure whether it worked

Each play also names its dependencies under "Prerequisites." A dependency graph illustrates them further: a solid arrow points to plays that build on a given play, and a dotted arrow means it helps but is not required. Elena can draw her brief from those parts and check the prerequisites first.